**Briefing for Reviewing Counsel: Resolutions and Votes in a Board-Minutes Draft**

*What arrives.* Anthropic's corporate-legal plugin, found in the GitHub repository anthropics/claude-for-legal, includes a board-minutes skill. Under its Step 5, Claude is to deliver the full draft of the minutes and follow it with a review checklist, which should be verified before anything circulates.

*What to check against the meeting itself.* Four checklist items test whether the draft matches what happened. Each director's presence or absence has to agree with actual attendance. The quorum has to be confirmed as correct. Resolution language must match what was actually approved, and the checklist adds "check wording carefully." Votes must be recorded correctly, with attention to any abstentions or dissents that should be noted.

*What the skill leaves undecided.* Matching the wording of a resolution to what the board approved is a different question from whether the resolution is legally valid or sufficient. The skill does not answer the second question. It drafts in house format, the style learned from the company's seed minutes, and legal judgment on adequacy stays with the attorney.

*When there is no meeting.* For a written consent in lieu of a meeting, the board-minutes skill points to another command:

```
/corporate-legal:written-consent
```

The skill behind that command covers three things: searching for precedent, confirming state law, and giving the scope warning for major one-off actions.